An on-call alert fires for a garden-design assistant: calls to Claude are coming back as 503 errors. The on-call developer suspects an outage, then notices that a colleague selected the company's Amazon S3 bucket for that workspace a few minutes earlier.

The error code settles it. On Claude Platform, when a workspace with no bucket starts using customer-owned storage under Enterprise Frontier Safeguards (EFS, currently in beta), Messages API requests to the workspace can return a 503 with the code `storage_not_ready` while the change is taking effect. This can happen even when setup succeeded. The remedy is to try again in a minute.

The switch usually completes within 10 minutes, though it can run longer. Requests in this period should be tests with no sensitive data, continuing until 10 minutes after new objects arrive under `slab/` or `safeguards-data/slab/`.